An `advisor_message` entry in `usage.iterations[]` records one call to the advisor model made through the Claude API's beta advisor tool. Such a call is its own sub-inference, charged at the advisor model's rates, and the entry's `model` field says which advisor ran:

```json
{
  "type": "advisor_message",
  "model": "claude-opus-5-6",
  "input_tokens": 823,
  "cache_read_input_tokens": 0,
  "cache_creation_input_tokens": 0,
  "output_tokens": 1612
}
```

Entries in the same array with `type: "message"` belong to the executor, the faster model doing the task, and are charged at the executor model's rates.